**Q: I'm curious why the claude-for-legal written-consent skill sends same-day consents on big deals to outside counsel. My guess is that it's about risk, not about the plugin being unable to write them. Is that it?**

Your guess matches the reason that the skill gives. The written-consent skill in Anthropic's corporate-legal plugin says a board consent for a major one-off action, such as M&A, financing or dissolution, goes through outside counsel review when the user wants it signed today. Its explanation reads: "Not because the plugin can't draft it — because a wrong consent on a major action is a one-way door, and the urgency pressure is exactly when mistakes happen." The skill's stop message adds that this combination is when mistakes on a board consent become hardest to unwind.